Some prompt engineering skill is general craft and reaches past the techniques tailored to Claude. A developer who wants to study that broader material can read a post on the claude.com blog. It is the article on best practices for prompt engineering, found at the address claude.com/blog/best-practices-for-prompt-engineering.